**Q: Any suggested uses of Claude Code artifacts for on-call engineers or engineering managers?**

Anthropic suggests one for each. An artifact is a live web page that Claude Code builds from a session and can republish as work continues. For SRE and on-call engineers, the suggestion is an incident page that grows during the investigation and becomes the postmortem. The sample prompt reads: "Turn this incident into an artifact — timeline, suspect commits, error spike from our monitoring — and republish as I work through it." Engineering managers are pointed toward a page of what actually shipped, built from merged PRs, with the prompt: "Build an artifact of what merged on my team this week from the PRs, grouped by project."